**How to get a quick number from `/analyze` without a warehouse connection**

The `/analyze` skill belongs to the Data Analyst plugin (`data`) in Anthropic's repository anthropics/knowledge-work-plugins. It handles everything from quick lookups to formal reports, and it is meant for looking up a single metric, investigating the cause of a trend or drop, comparing segments over time, or preparing a formal data report for stakeholders. These steps cover the first of those cases when no data warehouse is connected.

**1. Install the plugin.**

```
claude plugin marketplace add anthropics/knowledge-work-plugins
claude plugin install data@knowledge-work-plugins
```

**2. Ask in plain language.** The form is `/analyze <natural language question>`, for example:

```
/analyze How many new users signed up in December?
```

The skill advises being specific about time ranges, segments or metrics when possible. Mentioning table names, if you know them, speeds up the process. For complex questions, the skill notes that Claude may split the work into multiple queries.

**3. Provide the data.** With no warehouse connected, the skill tells Claude to ask you for one of three things: pasted query results, an uploaded CSV or Excel file, or a description of the schema. In the last case Claude writes queries for you to run yourself, drawing on the `sql-queries` skill for best practices specific to your SQL dialect. Analysis begins after the data is provided.

**4. Read the answer.** For a quick answer, meaning a single metric, simple filter or factual lookup, the skill has Claude state the result directly with relevant context. The query used is included too, collapsed or in a code block, for reproducibility.